When does the fetch from the SWA Agent happen in an Idira Secure Workload Access (SWA) workload that keeps its JWT-SVID identity token in memory? It happens at each point where the Anthropic Python SDK needs a new access token, because the SDK runs the developer's function then. The return value is the token string, `svid.token`.

```python
from spiffe import JwtSource

jwt_source = JwtSource()

def fetch_jwt_svid() -> str:
    svid = jwt_source.fetch_svid(audience={"https://api.anthropic.com"})
    return svid.token
```

Register the function by passing it to `WorkloadIdentityCredentials` as `identity_token_provider=fetch_jwt_svid`.